**Is Code Review Enterprise-only?**

It isn't. Anthropic's Claude Code product page lists Code Review, which checks pull requests for bugs on plans using GitHub, as available on both the Team plan and the Enterprise plan. The same list of features shared by Team and Enterprise has three other entries: Claude Code on web and mobile, Claude Cowork, and Claude Design, Slides, and Docs. Usage limits apply to these plans, so having a feature on your plan doesn't mean unlimited use of it. Anthropic also notes that plans are subject to change at its discretion.